The `issuer_url` field tells Anthropic which Okta custom authorization server a federation issuer represents in Claude API Workload Identity Federation. Its form is `https://<your-domain>.okta.com/oauth2/<auth-server-id>`, and the path becomes `/oauth2/default` when Okta's built-in default server is used. This example body registers an issuer called `okta-prod`:

```json
{
  "name": "okta-prod",
  "issuer_url": "https://acme.okta.com/oauth2/aus1a2b3c4d5e6f7g8h9",
  "jwks": { "type": "discovery" }
}
```